**Q: If I switch off usage credits for our Claude organization, PR Steward stops costing us anything, right?**

No. Billing for PR Steward, the feature that pushes commits to GitHub pull requests to address review feedback and attempts to fix failing checks and merge conflicts, continues while usage credits are turned off. Don't rely on that switch to halt charges.

Use PR Steward's own controls instead. Its monthly limit is in **Organization settings > Usage**, under **Services**, in the **PR Steward** row. A repository's spend cap and monthly spend limit are in that repository's **Edit** dialog, and spend can pass either of those two before PR Steward pauses or stops. To end its work on a single pull request, comment `@claude stop` there.